**Cresta's lessons from Conductor: short version?**

Cresta's team, which built the agent builder Conductor on the Claude Agent SDK, gives four best practices:

1. **Dogfood your products.** Conductor served as an internal tool before it became a product.
2. **Focus on your unique advantages.** Cresta separated the expertise only it could bring from what the Agent SDK already offered.
3. **Decide what parts of your agent need to be deterministic.** Harden the enterprise-critical workflows that can never go wrong, and keep the rest flexible.
4. **Getting to production is the easy part.** The team puts the initial build at only about 20% of the effort, with testing, optimization and continuous improvement taking the other 80%.